Rebooking appointments on grooming salons' websites is the pitch for a pet-owner app. Its developer pictured Claude clicking around in a browser somewhere on Anthropic's servers and planned only a chat screen.

The browser use tool on Claude Platform works the other way around. It is a client toolset: Anthropic defines the tools under the type `browser_toolset_20260801`, while the developer's application supplies the browser and runs every call against its own browser automation. Nothing executes on Anthropic's side, so the app needs a component that drives a browser and produces tool results.

Two risks deserve thought before deployment, since Claude reads and acts on live webpages. Everything a salon's page supplies is untrusted input. The actions Claude takes can also have real effects, so a click on a cancel button can cancel an actual appointment.